Shoppers at a furniture store ask a chat widget whether a sofa will get through their door, up a stairwell and around a corner. The widget runs Claude Opus 4.8 with the effort parameter, which trades intelligence for speed and cost, set to `low`. Its answers check the door width and skip the corner.

Moderately complex tasks at `low` effort carry some risk of under-thinking on Claude Opus 4.8. When reasoning on complex problems looks shallow, the better fix is raising effort to `high` or `xhigh`, ahead of any attempt to prompt around it.

The store may decide that the widget has to stay at `low` for latency. In that case the developer adds targeted guidance to the prompt:

```text
This task involves multistep reasoning. Think carefully through the problem before responding.
```